**Claude Managed Agents and zero data retention**

Claude Managed Agents (beta), together with its MCP connector for Model Context Protocol servers, is not eligible for zero data retention (ZDR). One exception exists: self-hosted Managed Agents under Legacy ZDR. Sessions in Claude Managed Agents are stateful resources, and a session's transcript persists until you delete it.